**Protecting memory calls when clearing is on**

An agent that writes a note to `/memories` and then has that call's result wiped from context may no longer know what it stored. This risk arises on the Claude API when tool-result clearing, which removes old tool results, is layered with the memory tool. The memory tool docs explicitly recommend exempting memory in that case. The exemption is one line on the `clear_tool_uses_20250919` edit inside `context_management`, shown here in Python:

```python
"exclude_tools": ["memory"],
```

A Claude Cookbook run used this line with the betas `context-management-2025-06-27` and `compact-2026-01-12` enabled.